Before any ingress exists, a developer at a knitting-pattern shop wants to try the newly installed agent server from a laptop.

For a new self-hosted Claude Managed Agents install on Kubernetes, a port-forward and the `ant` CLI do the job. One terminal forwards the port:

```bash
kubectl -n cma-server port-forward --address 127.0.0.1 svc/cma-server 8400:8400
```

If another program already holds the port, the command fails. Free the port and run it again before going on, because that program could read the keys that you send there.

A second terminal points `ant` at the forwarded port and reads the server API key from the `cma-server-keys` Secret:

```bash
export ANTHROPIC_BASE_URL=http://127.0.0.1:8400
export ANTHROPIC_API_KEY=$(kubectl -n cma-server get secret cma-server-keys -o jsonpath='{.data.CMA_SERVER__API_KEY}' | base64 -d)
```

The address is `127.0.0.1`, not `localhost`. These object names belong to a new install, and they differ if the server values file has `earlierNames: true`.